Hidden instructions and prompt injection are among the risks that Anthropic addresses for its proactive agent. The defenses against them originate in the company's research on browser use, and Anthropic states that broader coverage of the risk also comes from its models and safeguards. The app that carries these defenses is Claude Duet, which Anthropic built for professionals and small business owners.